Years after signing, M&A diligence can reveal that a counterparty or its successor may still hold residual rights in work product a company believed it owned. To put that risk in front of a lawyer, the review memo carries a block that identifies the contract section and issue, describes the risk, proposes replacement language, and routes the gap to the approver named in the practice profile, `~/.claude/plugins/config/claude-for-legal/ip-legal/CLAUDE.md`. The block is headed as follows:

```markdown
## ⚠️ ASSIGNMENT GAP
```

It is defined by `ip-clause-review`, a skill in the `ip-legal` plugin of Anthropic's claude-for-legal repository.